A customer support lead is deciding whether to ask her admin for more than one tool connection for Claude. Answering a single escalation usually means checking a chat discussion, a document, a ticket and some usage data, and she wonders whether extra connections really change what Claude can do.

Anthropic reports that, running Claude Tag internally, it found the product's value compounds with tool and context access. Claude Tag puts Claude in shared team channels with its own accounts for connected systems. According to Anthropic, each connected system makes every other one more useful, because Claude can combine context across them. It can pull a thread from Slack, a doc from Drive, a ticket from a tracker and a query from a warehouse into one answer that no single tool could provide. That internal finding supports requesting the systems her escalations span.